**Q: I left my phone in a taxi, and it was enrolled as a trusted device for Claude Code Remote Control. I can still get into my Claude account on my laptop. What do I do?**

Take these steps in order:

1. Open account settings at claude.ai/settings/account and select **Log out of all devices**.
2. Sign in again.
3. Check the **Trusted devices** section, which lists the devices enrolled to view or steer your Remote Control sessions, and remove the phone if it's still listed.

Removing a device revokes its credential immediately. The same procedure applies to a stolen device. If you ever can't sign in at all, an admin can use **Sign out everywhere** in the admin console on your behalf.